**Could a subagent I reuse from another project end up browsing sites my session's agent isn't allowed to visit?**

Not through its domain lists. In a Claude Managed Agents (beta) multiagent session, an agent listed in `predefined_agents` of `subagents` can shrink what `web_search` or `web_fetch` reaches, and it can never expand it.

Take a session's agent with `allowed_domains` of `example.com`. If the reused agent sets `blocked_domains` to `forum.example.com`, it stays within `example.com` and loses the forum host. If it sets its own `allowed_domains` to `docs.example.com` and `example.org`, it reaches only hosts covered by both lists. That leaves `docs.example.com` and its subdomains, while `example.org` remains out of reach because the session agent's list doesn't cover it.